**I'm setting up Claude Desktop for our developers. Which settings file should hold the proxy and TLS variables?**

It depends on the session type. This covers the proxy variables, `CLAUDE_CODE_CLIENT_CERT`, `CLAUDE_CODE_CLIENT_KEY`, `CLAUDE_CODE_CLIENT_KEY_PASSPHRASE`, `NODE_EXTRA_CA_CERTS` and `NODE_TLS_REJECT_UNAUTHORIZED`.

* For a local, SSH or WSL Code tab session signed in through claude.ai, any settings file works.
* For the Code tab on a third-party provider, use managed settings or `~/.claude/settings.json`. This needs Claude Code v2.1.217 or later.
* For Cowork on the user's machine, use managed settings, again with Claude Code v2.1.217 or later.

If Desktop starts a session with one of these variables already set, Claude Code can ignore the value in any settings file. Before deploying managed settings, check how to keep the restrictions that Desktop passes to its sessions.